`ISetVideoOrderHelper` is a Windows-only helper in the Zoom Meeting SDK that batch-sets the order of participant videos in gallery view. The advanced video guide in the Zoom plugin for Claude, kept in the anthropics/knowledge-work-plugins repository, gives two limits for it. At most 49 users can be ordered. When several users are assigned the same position, only the last assignment applies. Positions are 0-based and are assigned with `AddVideoToOrder`:

```cpp
orderHelper->AddVideoToOrder(hostUserId, 0);      // Host at position 0
orderHelper->AddVideoToOrder(presenter1Id, 1);    // Presenter at position 1
```